**Chosen versus unchosen `not_available` in Claude Tag**

Whether anyone picked the value decides its effect. A plugin showing `not_available` because no setting was ever chosen can still be added to a Bundle, but one that an administrator set that way can't. An administrator's `not_available` marketplace default also blocks plugins lacking an organization-wide setting. So does any member group's own installation setting for the plugin. Turning skills off in claude.ai blocks additions as well, though plugins Anthropic publishes for Claude Tag are exempt. In each blocked case, the Claude Tag API, a beta for Claude Enterprise organizations, returns `400` with `plugin_not_available`.